To report on how visitors find a travel blog through search, its owner downloads one file for search terms, another for countries and another for pages, then stitches them together by hand. That split comes from Google Search Console, whose default on manual export is one CSV per dimension. Austin Lau, growth marketing lead at Anthropic, explained in a June 3, 2026 article how he avoids it. He has Claude Cowork, in the Claude desktop app, connected to Google Search Console. It pulls the data he cares about, namely queries, countries and pages, and reconciles it into a single sheet. This replaces exporting a pile of CSVs and building pivot tables or combining files manually, which is the routine the blog owner repeats each time.